What changes when one task is run on a stock Claude Code setup and then again on a tuned one? Seeing that difference firsthand is the stated end point of a Code with Claude session about how Anthropic engineers work. The tuning consists of adding project context files, custom commands, hooks and subagents to a real repository, following Anthropic's internal practice, and attendees do the configuration themselves. Anthropic lists this session under the name "How we Claude Code".